**Sometimes I only care whether the log itself is still append-only, without paging through all the events. Possible?**

Use `axt-verify checkpoint`. It performs just the checkpoint and append-only steps for your Access Transparency transparency log (in beta): verifying the latest signed checkpoint and proving that the log only grew.

The complementary case has its own command. When you already hold events, such as an auditor's sample, your own export or a fresh re-export, run `axt-verify events FILE`. It proves that each event in the file is still committed in the log under the current checkpoint. It does not read the Activity Feed and leaves the state file alone, so it does not tell you what the feed serves today.